An old lathe has seized in a small job shop, and the owner assumes no software can help because the machine has never had a sensor on it. The `breakdown-to-next-report` skill in Anthropic's Claude for Manufacturing plugin expects this case. It notes that having no sensor data for an asset is very common, because most machines are not instrumented. The skill tells Claude to proceed on the remaining evidence, which is the maintenance history, the technicians' close-out notes, photos and the manufacturer's manual, and to say clearly that sensor evidence was unavailable. The same handling applies when the historian export, the CSV of sensor readings around the failure, is missing. The owner can still get a ranked list of likely causes for the lathe, with a plain statement that no sensor evidence went into it.